**Q: PaidSync TikTok plugin: which connector, and where does it point?**

The TikTok Ads Skills by PaidSync.ai plugin, listed in the Claude marketplace, includes one connector. Its name is Paidsync, and it connects to `mcp.paidsync.ai`. That connector is the plugin's live route to your data, the alternative being to work from TikTok Ads Manager exports. It ships alongside the plugin's six TikTok Ads skills, which cover the account audit, wasted spend, pixel and Events API check, creative fatigue, campaign build and results recap.